A month-end close with no prior commit, an auditor's balance confirmation or an ad-hoc look at past holdings can run into a limit of the TRES Finance Archives report, which relies on commit-based snapshots. Another report avoids that limit by reconstructing balances whether or not a commit exists for the chosen date. For most "historical balance" questions, the tres-report-advisor skill's catalog recommends that report by default: the Historical Balance Format.